**Q: I figured cloud threads in a Claude Code project ignore `CLAUDE.md`, so I was going to move our build commands into project memory. Good plan?**

Leave them where they are. In Claude Code Projects (public beta), each cloud thread reads the `CLAUDE.md` files in the project's repositories when it starts. Rules about a single repository, like its build commands, belong in that repository's `CLAUDE.md`.

Project memory, the notes Claude keeps as files, is for things about the project itself, such as requirements, decisions, and pitfalls. One condition applies: the repository has to be part of the project. If a cloud thread adds a repository to itself partway through a task, that repository's `CLAUDE.md` wasn't there when the thread started.